A molecular biologist at a small startup is about to begin a new program. He needs a plan for the experiment, a DNA design he can send off to be made, a view of what rival companies are testing in patients, and some candidate explanations to test.

These tasks appear in the "Discover and plan" stage of Anthropic's Claude Science product guide, which covers early-stage research. For the bench plan, Claude Science covers experiment and protocol design, construct design, and assembly strategy for ordering. For the view of rivals, it runs competitive trial scans cross-referenced with preclinical model availability, so the trials are set against which models exist for work before human studies. For the candidate explanations, it offers hypothesis generation against pathway and ontology references, an ontology being a structured vocabulary of biological terms.